**The Instructions field in Claude for Word**

The Instructions field holds persistent preferences for Claude for Word, the Microsoft Word add-in on Pro, Max, Team, and Enterprise plans. To reach it, open Settings in the add-in sidebar. Whatever is entered there applies to every conversation in Word. Its scope ends at Word: these Instructions are separate from any Instructions set in Excel or PowerPoint.